**One session should succeed and the next should fail**

Ask the same agent for the same MCP tool twice, once with just the grant's vault attached and once with no vault. The first session needs to deliver the tool's answer in an `agent.mcp_tool_result` event, after you confirm the tool call should it be waiting. For the second, look for `session.error` reporting `no credential is stored` against this MCP server's entry. That pair opens the ordered tests for a `wag` credential under workload authorization grants, a beta feature of self-hosted Claude Managed Agents.